Development and production should not share one set of app credentials for a Zoom App; each should have its own. App credentials here are the values that Zoom Marketplace shows under a Zoom App's App Credentials, which fill `ZOOM_APP_CLIENT_ID` and `ZOOM_APP_CLIENT_SECRET`. The advice to keep the two environments separate comes from the partner-built Zoom plugin for Claude in the knowledge-work-plugins repository, in the notes of its Zoom Apps SDK environment variables reference.